The product management exercise in the Launch stage chapter of Anthropic's Founder's Playbook asks founders to have Claude design a lightweight product management operating system. It has four parts: a defined sprint cadence, a minimum spec template, a bug triage decision tree, and a weekly metrics brief that pulls from the startup's actual data sources. Founders then set up Claude Cowork to implement and run the system's recurring operational elements, like scheduling, routing, and report compilation, so these happen on schedule without them.